Before her team adopts anything new, the owner of a commercial cleaning company asks what it is for. She needs more prospective customers, fewer messages sent to dead addresses, and fuller records for the contacts she already has. A colleague has pointed her to the Tomba MCP Server, a plugin in the Claude marketplace.

Its listing names three uses: lead generation, email verification, and contact enrichment. These match her three needs in order, from finding prospects to checking addresses to filling out existing records. The listing also says what the server supplies for those purposes. It offers a variety of tools, resources, and prompts meant to help users apply Tomba's capabilities, so tools are only one of three kinds of things that it includes.

The server does this by integrating with the Tomba.io API, and its listing carries an "Add to Claude" link.